Pine Labs Payments Assistant, the plugin that connects Claude to a Pine Labs merchant account, uses OAuth for access. In practice the user signs in with their Pine Labs credentials. The scope of what Claude can view follows from that authorisation: Claude can only see data for the accounts that the user authorises.